**Q: Our admin confirmed that `strictPluginOnlyCustomization` locks hooks in Claude Code. I assume my skill's frontmatter hooks are simply gone for good?**

They aren't. That managed setting locks hooks to plugins and managed settings, and plugin skills keep their frontmatter hooks under it. The fix is to deliver your skill as part of a plugin:

1. Move the skill into a plugin.
2. List the plugin in a marketplace.
3. Install the plugin from that marketplace.

One obstacle can appear along the way. Claude Code may refuse the marketplace with the message `is blocked by enterprise policy`. If you see that, ask your administrator to allow that marketplace so that you can install the plugin from it.